A vendor contract review built on generic market positions does not reflect how a particular legal team negotiates. Anthropic's commercial-legal plugin therefore asks Claude to confirm, before handing over a review, that it loaded and quoted the team's own playbook from `~/.claude/plugins/config/claude-for-legal/commercial-legal/CLAUDE.md`, and that it looked at the deal-breaker ahead of anything else. These are two entries on the quality checklist in the vendor-agreement-review skill of claude-for-legal.